Once the Activity Feed finally delivers an activity whose `created_at` matches the recorded `attested_at`, swap out the stand-in for the real thing. If instead two consecutive runs of the Compliance API's daily Security posture check come back without the attestation, mark the stand-in resolved, and reopen that same record if the attestation reappears. These are the endings of a row 10 placeholder, kept for an attestation that was shown while its activity was missing.